**Stopping or changing a tool call before it runs**

A Claude Code hook can let a pending tool call through, refuse it or alter its input. According to the hook-development skill in plugin-dev, the verdict goes in `permissionDecision` as one of three values, "allow", "deny" or "ask", and changed fields go in `updatedInput`. Both live under `hookSpecificOutput`, while `systemMessage` explains the outcome to Claude.

```json
{"hookSpecificOutput": {"permissionDecision": "allow|deny|ask", "updatedInput": {"field": "modified_value"}}, "systemMessage": "Explanation for Claude"}
```

The event that returns this output, ahead of any tool running, is PreToolUse.